**Q: Anthropic's coding prompt for the advisor tool: one block or several? Does order matter?**

There are two blocks, and the order is fixed. Both go in the system prompt of the executor, the faster model that does the work and consults the stronger advisor model through Claude's advisor tool (beta).

1. The timing block comes first. It says when to call `advisor()`.
2. The advice-handling block follows directly after it. It says how much weight to give the advice and when to adapt it.

Prepend the pair so that no other sentence mentioning the advisor appears earlier. The goal is consistent timing with around two to three advisor calls for each coding task. If the executor is Claude Haiku 4.5 running mostly coding or write-task workloads, an alternative block replaces both.